Sailors testing a tide-and-weather companion on watchOS 27 report garbled answers, and the developer traces the fault to what appears to be a mistake in the Swift package that connects the app to Claude. A three-line patch works locally. The developer wants to send it upstream.

The package is Claude for Foundation Models, kept in the `ClaudeForFoundationModels` repository at https://github.com/anthropics/ClaudeForFoundationModels. During the beta period, that repository does not accept pull requests from external contributors, so submitting the patch as a pull request is not an available route.

Bug reports are welcome, and they go through GitHub issues in the repository's issue tracker. The developer's next step is to open an issue there describing the garbled output. The same repository holds the package's source, released under Apache 2.0, along with a runnable example.